Claude for Outlook is Anthropic's add-in that brings Claude into Microsoft Outlook. On December 16, 2026, Anthropic announced in the post "Advancing Claude for Microsoft 365" that Claude for Outlook was generally available on all paid plans. It joined the existing add-ins, Claude for Excel, PowerPoint, and Word. The post also reported two changes to those add-ins: redesigned redlining (tracked edits) in Word and improvements to how Claude builds decks in PowerPoint.